Marek's laptop lost power in the middle of an afternoon of game scripting. When he restarts Claude Code, the record of his installed plugins turns out to be unreadable. He worries that a rebuild will wipe the only trace of what he had set up.

The record in question is the file `installed_plugins.json`. Claude Code 2.1.283, dated September 25, 2026, improved recovery for the case in which that file cannot be read at all. Before the file was rebuilt, its contents were kept in another file beside it. Marek does not have to guess the name of the preserved copy, because the release also made the plugin listing command name it:

```
claude plugin list
```

He runs that command, finds the file name in its output, and opens the saved contents.